**How to turn off streaming in self-hosted Claude Managed Agents**

A self-hosted Claude Managed Agents server can reach the model through a model gateway. Use this procedure when that gateway refuses streamed calls and you can't make it accept them. In that state, every turn fails until streaming is off. The procedure has three steps.

1. **Lengthen the read timeouts.** Set the read timeout on the model gateway, and on each of its proxies, to match the server's `limits.model_call_timeout`. That limit is 20 minutes by default. If you've changed it, match your own value instead.

2. **Move to the `gateway` provider if you use another one.** Begin by deleting any settings that `gateway` doesn't accept. One example is `inference.model_fallback`. Your server won't start if such a setting remains. Once those settings are gone, switch to the `gateway` provider. Skip this step if you already use `gateway`.

3. **Change the setting.** Set `inference.gateway.streaming` to `false` and apply the change.

The order inside step 2 matters: removal comes first and the switch comes second. Step 1 covers more than the gateway, so include the proxies when you raise the timeouts. Read timeouts that are too short on the gateway or its proxies are the thing to fix when replies don't stream and only the long ones fail.

The same procedure is the fallback for a second problem. When streamed long replies fail and you can't turn off buffering in the gateway, turn off streaming with these steps.